**What does a successful project usage response look like?**

*I'm designing a table for Claude Enterprise project analytics before our `read:analytics` key arrives. Which columns should I plan for?*

A 200 response from Get Project Usage (`GET /v1/organizations/analytics/projects`) is a JSON object with a `data` array and a `next_page` cursor. Rows in `data` can carry:

- Identity: `project_id`, `project_name`, `project_status`, `created_at`, and `created_by`, an object with `email_address`, `type` (always `user_actor`) and `user_id`
- Activity: `message_count`, `distinct_user_count`, `distinct_session_count`
- Money: `attributed_list_price`, `estimated_overage_spend`, `currency`
- Optional: `product`, `rbac_group_id`, `rbac_group_name`, `user_id`

Allow nulls in most columns: only `project_id`, `message_count` and `distinct_user_count` are neither nullable nor optional. `rbac_group_id` and the top-level `user_id` appear only when you group by them.